`claims-schema.sql` defines the six tables that hold a user's own claims in the fraud-detection skill of Anthropic's Claude for Healthcare plugin: `claims`, `claim_lines`, `claim_dx`, `members`, `enrollment` and `inpatient_stays`. Users map their 837/encounter feed into these tables, following LOAD-CLAIMS.md, and land them in this database file:

```
~/.claude/data/healthcare/fraud-detection/data-cache/corpus.duckdb
```